How can the developer of a grant-writing assistant tell that a migration worked? She has stopped using a nonprofit's own Claude API key and now sends its traffic from her own organization, and she worries the charges have become hers.

The User profiles page in the Claude Console shows the result. Once a customer moves from their API key to Linked billing, part of the Claude Platform OAuth beta, and requests set `bill_to: "user_profile"` in `billing_policy`, those requests add to the profile's **Requests** and add nothing to **Your spend**, which is your own cost for that profile's requests.

A rising request count beside an unchanged spend figure is therefore the expected picture. The figures refresh about once an hour and a request can take a few hours to appear. The page doesn't display what the customer paid.